**Compliance API access keys and their scope**

The Compliance API, Claude's record of conversation content, is enabled by the Primary Owner. Its access keys are scoped at the moment they are created. A Primary Owner can create a key that covers every organization under the parent, or a key limited to a single child organization, since scope is a per-key choice made at creation. An Owner key covers that Owner's organization only.